Claude Desktop v6.28899.2 (2026-11-19) changed what happens to text typed while a page is loading. If the user switches organization in another window, that text is cleared. The same switch affects a first message that is waiting to send: the message isn't sent, and the app shows a notice saying so. The change was listed among the general ones for the release.